**Change the prompt or change the resolution?**

That depends on how the clicks fail. If a desktop agent using Claude's computer use tool is inaccurate all the time, low resolution is the likely culprit, and the first experiment is 1280x720. If it instead lands on a completely different element, look at the wording of the request and at whether similar-looking elements sit close by. Dividing the task into smaller steps helps there. So does describing the target by location, for example "the blue Submit button in the bottom-right", a technique called a positional prompt.